**Q: When I remove a Claude Tag Bundle from a Slack workspace through the API, do I just get an empty response, or is there something I can check?**

You get a body you can check. A successful call to the beta Detach Bundle endpoint in the Claude API returns HTTP 200 with a `BetaClaudeTagDeletedBundleTarget` object, which confirms that the Bundle was detached. Its shape, with placeholder values, is:

```json
{
  "id": "id",
  "bundle_target_id": "bundle_target_id",
  "type": "bundle_target_deleted"
}
```

The same object comes back whether the Bundle was detached from a Slack workspace or a Slack channel. Read the identifier from `bundle_target_id`, because `id` is deprecated. Repeating the detach returns 404 instead of this object.